`claude plugin marketplace update`, run in the shell with no marketplace name, refreshes the listing of every plugin marketplace in Claude Code:

```bash
claude plugin marketplace update
```

The command doesn't upgrade anything you have installed. Your plugins remain at their current versions afterward, so it isn't a way to update every plugin at once.